**Questions and answers on the origin and design of MCP**

*Who created the Model Context Protocol?*
David Soria Parra and Justin Spahr-Summers created the Model Context Protocol (MCP) at Anthropic.

*What prompted it?*
David Soria Parra was frustrated by constantly copying code between Claude Desktop and his IDE, or Integrated Development Environment. He saw a classic M×N problem, in which multiple applications need multiple integrations, and pitched Justin Spahr-Summers on building a protocol to solve it.

*Was it modeled on an earlier protocol?*
Yes. Its creators designed MCP based on the Language Server Protocol.

*When did it become open-source, and why?*
They open-sourced it in November 2024 with Anthropic's support, so that the entire AI ecosystem could benefit.

*Why does Anthropic call it "USB-C for LLMs"?*
Before USB-C, gadgets had their own cables, such as Lightning, micro-USB and proprietary camera connectors, and USB-C provided one universal connector in their place. MCP likewise provides a universal format for large language models (LLMs) to connect with external systems.

*How many integrations does a company have to build?*
One is enough for all AI connections. A company like Notion, Figma or Asana builds a single MCP server, the component that exposes its tools and data. That server works with any AI assistant that has implemented an MCP client, the component on the assistant's side. MCP servers published by developers or companies are compatible with any MCP client.